**Do the subagents in a Claude Code dynamic workflow see my conversation so far? And which tools and files can they touch?**

They don't inherit your conversation. Each subagent that a dynamic workflow's orchestration script spawns is a full Claude Code agent that starts with a clean context and sees only the prompt the script gives it. What it does share with you is the environment: it works in your session's working directory, and it uses the tool allowlist that you configured. For a job like checking a draft against source files, that means the draft and the sources should be on disk in that directory, and the allowlist should cover the tools the agents need.